Each Monday a script written by Oksana, an administrator at a marketing agency, pushes the agency's client names into the list of labels used on Claude projects. One former client has returned, and its label was archived last year. She wants to know whether adding the name again brings it back.

It does not. In the Claude API's beta Organization endpoints, a value is added to a project tag key's list with:

```
POST /v1/organizations/apps/project_tag_keys/{project_tag_key_id}/values
```

When the value is already on the list, it is returned unchanged, so her weekly repeats alter nothing that exists. The same rule covers the returning client: an archived value stays archived. Getting the value back in the response is therefore no proof that it is active. Oksana's script should check `archived_at` in the response to tell whether the value it received is archived.